# Channels that span different Claude organizations

Claude Tag, Claude's presence in Slack, takes its settings from a Claude organization to which a Slack workspace has been paired. In an Enterprise Grid, one channel can be shared across more than one workspace, and those workspaces may be paired to different Claude organizations. No single organization's settings then cover the channel, and Claude replies:

> This channel is shared among several Claude workspaces, so Claude cannot respond here.

Uncertainty produces the same outcome. When Claude can't confirm that the workspaces in the channel share one Claude organization, it also declines.

The refusal is not posted under every message. It appears when a person mentions Claude directly, or addresses it in a thread it has already joined. All other messages in the channel receive no reply of any kind.

Neither the guest policy nor any scope setting changes this result. Consider an organization Owner who sets **How should Claude work in channels with guests** to **Full access** for the scope. That choice removes the guest check, which is Claude's test for Slack guest accounts in a channel, but a Grid-shared channel still differs from a single-workspace one. Where the workspaces connect to different Claude organizations, Claude posts the refusal above instead of replying. Where they all share one Claude organization and **Respond in all channels** is on, Claude does reply, using only that organization's default access and settings.

The remedy for the refusal is a change of location. Move the conversation to a channel that belongs to a single workspace, or continue it in a DM.